**Reporting a UI problem to Claude Code**

A report such as "the login button extends 20px beyond the container border on mobile screens" says exactly what is wrong, which "the button looks weird" does not. Anthropic advises pairing that kind of precise description with screenshots when bringing a user interface issue to Claude Code. When the software is a command-line tool, before and after terminal outputs are the thing to share. The heading for this advice in Anthropic's guide on scaling agentic coding is "Use visual debugging strategically."